**Artifacts came out some time after Claude 3.5 Sonnet, right? I remember them as separate launches.**

They shared a date. Claude 3.5 Sonnet and the Artifacts feature both became available on June 20, 2024. This is one of the facts tested in the evaluation set of the Claude Cookbook guide "Retrieval augmented generation", published July 2, 2024, which used the Claude documentation as its knowledge base. In the guide's recorded run, an answer giving June 20, 2024 for the model and the feature was marked correct, even though its wording differed slightly from the reference answer.